While filling in a configuration inventory, a junior administrator named Bea finds two geography-related rows and assumes they mean the same thing. They don't, and the Claude Compliance API reports them separately through `GET /v1/compliance/organizations/{organization_id}/settings`.

`us_only_inference_enabled` ("US-only inference") reports whether inference runs only in the United States. It is reported for Claude Enterprise organizations, and it shows whether the arrangement is in place at the organization level.

`location_metadata_enabled` ("Location metadata") concerns the members instead. It reports whether Claude can use members' approximate location, meaning city or region.

Bea labels the first row as where inference runs and the second as whether Claude can use a member's rough whereabouts. Both are booleans in the `settings` array, each with a `name` and a `value`.